When a user of the S&P Global plugin asks Claude for a company one-pager, a company profile or a tear sheet, one skill is meant for the request. It takes S&P Capital IQ data through the Kensho LLM-ready API MCP server and uses it to generate a professional company tear sheet. The skill is named `tear-sheet`.